**Q: I keep my work under a plain `projects` folder that isn't a git repo. If I trust that folder in Claude Code, is everything below it fully trusted?**

Not fully. Outside a git repository, Claude Code keys workspace trust on the directory you started it from, and the trust applies when you run `claude` in any subdirectory apart from a nested git repository. A clone inside `projects` isn't covered.

For the subdirectories that are covered, an interactive terminal session treats each one as a folder whose parent you trusted. That inherited trust doesn't extend to the allow rules or additional directories in the subdirectory's own `.claude/settings.json`. Those stay unused until you accept the trust dialog there, which appears again.